The EFS-on workspace, meaning a Claude Platform workspace where Enterprise Frontier Safeguards (EFS) is turned on, treats all of its traffic the same way: each request sent through it gets EFS, and the safety data for that request is held in the platform's bucket. A platform serving Claude to end customers must therefore never send a non-EFS customer's requests there. That rule covers customers who aren't eligible and customers who get neither EFS nor zero data retention (ZDR) from the platform.